**Scenario walkthrough: a software company using Claude on AWS in its product and for its staff**

Anthropic says customers can combine the ways of building with Claude on AWS. A hypothetical maker of a project management tool shows how two separate needs map onto them.

**Need one: an agent inside the product**

Software companies could build agents into their own products for their customers, according to Anthropic. In its example, an agent in a project management tool takes a project's tasks and files, drafts a campaign brief and hands it back for review. Anthropic calls Claude Managed Agents ideal for long-running complex work spanning many systems. Its other hypothetical uses are a manufacturer's agent that moves a decades-old system to a modern language while engineers review the changes, and a financial services firm's agent that tests controls before an audit and reports what needs fixing.

With Claude Managed Agents for Amazon Bedrock, announced in public preview at AWS re:Invent, the company's team would build under the AWS governance controls it already uses. IAM would manage the agent's access, and CloudTrail would log activity.

**Need two: Claude for employees**

Two options cover everyday work, and both include Chat, Claude Cowork and Claude Code.

Through Claude Enterprise in AWS Marketplace, the company could give each employee those three in a single seat and manage them with enterprise admin controls.

Through Claude Desktop on Amazon Bedrock, employees would work in the Claude desktop app, and their requests would run through Amazon Bedrock in the company's own AWS account.